The `mcp_oauth` vault credential has two prerequisites on a self-hosted Claude Managed Agents server. It stores tokens for a Model Context Protocol (MCP) server that uses OAuth. First, the server refuses it without encrypted storage, meaning an encryption key or a secret manager; the Kubernetes and Docker Compose installs set the key. Second, the token endpoint's exact hostname must be in `mcp.allowed_hostnames`. If it's absent, refreshing the access token is impossible and the agent's access ends at expiry.